`spend_limit` and `spend_summary` are two fields of the Claude API's `IncreaseRequestApproveResponse` object. `spend_limit` is a `SpendLimit`, meaning a configured spend limit: a cap on metered spend for one scope and period. `spend_summary` is a `SpendSummary`, the per-member effective-limit report row from `GET /spend_limits/effective`. Either field can be `null`.

```
spend_limit: SpendLimit or null
spend_summary: SpendSummary or null
```